**Sharing a customized /standup skill**

A customized `/standup` skill in Claude Cowork carries your team's channel list, status labels and handoff template. The skill starts out in the Engineering plugin and picks up those details when you edit it for on-call handoffs. You can share the customized version with teammates so that every engineer in the rotation produces the same brief and nobody starts a shift blind.